**Q: For Microsoft Foundry on our Claude apps gateway, isn't an API key the simplest and best choice?**

An API key works, but it isn't the preferred method. On a `foundry` upstream in `gateway.yaml`, the preferred setting is `use_azure_ad: true`, which resolves through `DefaultAzureCredential`. That covers Managed Identity on AKS, ACI or App Service, the Azure CLI, and environment credentials.

```yaml
upstreams:
  - provider: foundry
    resource: example-foundry
    auth: { use_azure_ad: true }
    # OR an API key:
    # auth:
    #   api_key: ${FOUNDRY_API_KEY}
```

Keys supplied through `auth.api_key` have two drawbacks to weigh: they are project-wide, and they don't rotate automatically.